A podcast-scheduling assistant in Python has two finished exchanges in `history`. Its developer wants to condense the first while the second keeps its reasoning. Compaction (beta) on the Claude API does this on Claude Fable 5.1, whose prefix check accepts API-written summaries. The compaction call repeats the model, system prompt, betas and thinking setting of the earlier requests:

```python
shared = dict(
    model="claude-fable-5-1",
    system="You help schedule podcast episodes.",
    betas=["compact-2026-09-04", "thinking-binding-controls-2026-08-01"],
    thinking={
        "type": "adaptive",
        "block_binding": {"prefix_mismatch_behavior": "error"},
    },
)
summary = client.beta.messages.create(
    **shared,
    max_tokens=16000,
    messages=history[:2],
    compaction={"type": "summarize"},
)
if summary.stop_reason != "compaction":
    raise SystemExit(f"No summary: {summary.stop_reason}")

history = [
    {"role": "assistant", "content": summary.content},
    *history[2:],
    {"role": "user", "content": "Which episode goes first?"},
]
response = client.beta.messages.create(**shared, max_tokens=8192, messages=history)
print(len(response.input_transformations or []))
```

A `stop_reason` of `"compaction"` confirms that a summary came back. The rebuilt history places it ahead of the kept turn and the new question. A printed zero means no thinking block was dropped.